**Q: Presumably `data-consolidate` just saves its documents to a folder and tells me the path?**

No. The Claude for Manufacturing skill tells Claude to print every document it produces in the reply, in full, because a document only on disk "has been neither seen nor checked." Saving a copy as well is fine, as Word or Excel per `../../shared/replies.md`, but never as `.txt`, and a file is never acceptable in place of the reply. Two related rules apply. A record handed to another skill is saved and summarised, never pasted as raw YAML. The name recorded on an approval is asked for, never taken from the account.